# Reply to a product manager: five requests for an art marketplace built on Claude Opus 5.6

Thanks for the feature list. Here is how each item lines up with Claude's vision feature on the Claude API.

**"Write descriptions from artwork photos."** This fits. Claude interprets and analyzes images, and it accepts JPEG, PNG, GIF and WebP files. For animated files, only the first frame is used.

**"Remove backgrounds and make room mockups."** This does not fit. Claude understands images only; producing, editing or manipulating one is outside what it can do.

**"Badge pieces as human-made."** We should not base this on Claude. It has no way to determine whether an image was AI-generated, and if we ask, the answer may be wrong. It is unsuitable as a detector for fake or synthetic pictures.

**"Pull the capture date from the file."** Claude never receives image metadata and does not parse it. If we want the date in a description, our code has to read it and put it in the prompt text.

**"Review a whole portfolio in one call."** This is feasible within limits. The API takes up to 600 images per request, dropping to 100 on models with a 200k-token context window; testers using claude.ai get 20 per turn. Beyond 20 images in an API request, each image faces a lower dimension limit. Size caps apply to each image and to the request as a whole, and the request cap can arrive before the image count does.

You also asked about removing withdrawn artwork. Uploaded images cannot be deleted unless they went in through the Files API, which lets us delete them. Anthropic does not train models on uploaded images.